Displaying just Claude's answer takes a small filter, because a reply from the Claude API comes in blocks and some of them can hold Claude's thinking. This Python loop goes through the full reply and prints only the part meant for readers:

```python
for block in response.content:
    if block.type == "text":
        print(block.text)
```

The blocks that pass the check are text blocks. The filter is for display, and the conversation history still saves every block.